**Q: I rerun the Claude Cookbook RAG notebook a lot while experimenting. Am I re-embedding all the documents and questions every time?**

You aren't. The Python `VectorDB` class in the Claude Cookbook's retrieval augmented generation (RAG) guide, published July 2, 2024, avoids repeat embedding in two ways. It stores query embeddings in a `query_cache` dictionary, so a repeated query reuses its vector. It also pickles the embeddings, metadata and query cache to `./data/{name}/vector_db.pkl`, where `name` is the name you gave the database.

`load_data` checks memory and then disk before embedding anything:

```python
if self.embeddings and self.metadata:
    print("Vector database is already loaded. Skipping data loading.")
    return
if os.path.exists(self.db_path):
    print("Loading vector database from disk.")
    self.load_db()
    return
```

In both cases it returns without embedding the data you passed in.